# Effective spend limits in a Claude Enterprise organization

A member of a Claude Enterprise organization can have a spend limit of their own or inherit one from a broader scope, such as a seat tier or the whole organization. The limit that resolves for the member is the *effective* spend limit. The Claude API reports it through List Effective Spend Limits, an endpoint in the beta organization API: `GET /v1/organizations/spend_limits/effective`. It lists each member's effective limit together with the spend so far in the current period. Only Claude Enterprise organizations are supported; Claude Console organizations are not.

The response's `data` array holds `BetaSpendSummary` objects. A row stands for one (member, period) pair for which the member resolves a limit, so a member with both a daily and a monthly limit appears twice. Every row has nine fields: `actor`, `amount`, `auto_raise`, `currency`, `period`, `period_to_date_spend`, `scope`, `source` and `spend_limit_id`.

The `actor` takes one of two forms. It is either a user within the organization or a scoped Admin API key acting on the organization's behalf, which has the type `scoped_api_key_actor` and a `scoped_api_key_id`. A user's `name` and `email_address` are null when the account is unavailable or has been deleted, but `deleted` is true only in the second case.

The `source` field names the scope from which the limit was inherited. It has the same possible shapes as `scope`: an object whose `type` is `user` (with `user_id`), `seat_tier` (with `seat_tier`), `rbac_group` (with `rbac_group_id`), `organization_service` (with `service`), `organization`, `workspace` (with `workspace_id`) or `usage_tier`.